A support technician at a remote fitness-coaching company keeps receiving screenshots from customers who cannot get into their video appointments, and the messages differ. The company's app uses the Zoom Video SDK for Web. The partner-built Zoom plugin's video-sdk/web skill, in Anthropic's knowledge-work-plugins repository, lists three common join errors with a cause and a fix for each.

`Invalid signature` means the JWT, the server-generated token used to join, is expired or malformed, and the solution is to generate a new signature. `Session does not exist` means the host hasn't started yet, so the app should show a "waiting" message and retry. `Permission denied` means the user denied access to the camera or microphone, and the app should request permission again. With this list she can tell whether the token, the coach's timing or the customer's permission choice is responsible.